**The escalation procedure in the MCP project**

The escalation procedure of the Model Context Protocol (MCP) project has three steps:

1. Document the decision, the options considered and the points of disagreement.
2. Present it to the escalation authority with a clear ask.
3. The escalation authority gives binding guidance, asks for more information, or escalates further.

The escalation authority is the role assigned to the issue type, such as the Maintainer in scope for a technical disagreement in a pull request.